**Old Claude Code versions taking up disk space under Homebrew**

Upgrading a Homebrew installation of Claude Code does not remove the versions that came before. Homebrew leaves them on disk, where they continue to use storage after the new version is in place. To get that space back, make a periodic habit of running Homebrew's `brew cleanup` command.